Results larger than 500 MB after gzip compression call for a `LIMIT` clause or an `UNLOAD` to S3, according to Anthropic's claude-tag-plugins redshift-api reference. Related ceilings are 64 KB for a result row, 100 KB for the query string and 40 statements in one `BatchExecuteStatement`. Twenty-four hours bounds both statement duration and result retention, while the `ClientToken` idempotency key is honored for 8 hours. Each cluster or workgroup also allows 500 active (`SUBMITTED`/`STARTED`) statements. These figures are the quotas of the Amazon Redshift Data API.